**Q: I'm brand new to MCP in Python. What's the smallest pattern for creating a server and giving it a tool?**

Two steps are involved with FastMCP, the high-level framework in the official MCP Python SDK. The Python guide in Anthropic's mcp-builder skill shows them as follows. First, pass the server's name to the constructor:

```python
mcp = FastMCP("service_mcp")
```

Second, place the `@mcp.tool` decorator above an async function:

```python
@mcp.tool(name="tool_name", annotations={...})
async def tool_function(params: InputModel) -> str:
    # Implementation
    pass
```

The decorator takes the tool's `name` and an `annotations` dictionary, abbreviated here as `{...}`. The function accepts `params`, whose type is a Pydantic model that validates the input, and it is annotated as returning a string. `InputModel`, `tool_name` and `service_mcp` are placeholders for your own names.